Q: We already have a spending commitment with Anthropic. I heard some of that can go toward buying Serval. Is that true?

A: It is, provided your organization is eligible. Serval, the AI-native service management platform powered by Claude, is available through Claude Marketplace, and eligible organizations can put a portion of their Anthropic commitment toward the purchase. Two limits apply: it is a portion of the commitment, and it depends on eligibility. The Marketplace listing for Serval invites interested buyers to contact the team to find the right path for their organization, which is the step to take if you want to confirm whether you qualify.